**Governing local MCP servers in an organization**

A local Model Context Protocol (MCP) server is a program that runs on a laptop or workstation, usually launched by the user's MCP client as a child process over stdio. For IT, security and platform administrators, two facts about these servers shape all policy.

First, local MCP servers are ordinary software that users install. The protocol has no means to inventory, patch or contain processes on machines it does not manage. That work belongs to endpoint and software governance, a responsibility administrators already hold, and MCP adds a new package type to it.

Second, administrators will not be asked first. Users add MCP servers the same way they add editor extensions, so policy should assume that installations happen without the administrator's involvement.

Two published decisions form part of a workable starting posture. One is a short allowlist of vetted servers, each with a pinned version, together with the criteria that a new server must meet to join it:

- an identifiable publisher
- readable source
- provenance metadata
- an SBOM (software bill of materials, a list of the components inside the software)

The approved path should be easier to follow than the unapproved one.

The other decision is a documented default runtime posture, a statement of how servers run on managed machines. "Third-party servers run in containers with no home-directory mounts" is one example. Writing it down keeps isolation from depending on each user's initiative.

An administrator who is unsure where to begin should start with two things: an inventory of MCP client configurations across the fleet, and a short allowlist of approved servers. Anything outside both is handled like any other unapproved software.